**I send the same long style guide to Claude on every Messages API call and see no cache reads at all. Did I miss a switch?**

If your requests contain no `cache_control`, yes. On the Messages API, prompt caching is opt-in, and `cache_control` is how you opt in. It can go in two places. At the top level of the request it enables automatic caching, which applies the cache breakpoint to the last cacheable block:

```json
"cache_control": {"type": "ephemeral"}
```

On individual content blocks it sets explicit breakpoints, up to 4 per prompt. To get reads, put the breakpoint on the last block that stays identical across requests, such as the end of your style guide. A breakpoint on a block that changes every time writes a fresh entry and never hits.